Streaming output needs a new entry point when Text Completions code is upgraded to version 1.x of the `anthropic` Python SDK. Under 0.x, the code passed `stream=True` to `client.completions.create()`, a method that 1.x does not have. In the Messages API port, the text is taken from `text_stream`, which belongs to the stream opened with `client.messages.stream(...)`.